**Lab exercise: write a Claude API cache probe in Ruby**

*Goal.* Find out whether an order-management agent on the Claude API gets prompt cache reads. The tool is a cache probe, a throwaway script that repeats one request and inspects the usage meters.

*Setup.* The agent has a tool that cancels orders. Since a probe may really execute the project's tools, configure a scratch environment rather than the live order store. The run also spends real tokens, so get it approved before starting.

*Task 1.* Choose one request typical of the agent's work and build it with the project's own code. Build it once, so that both sends carry the same bytes.

*Task 2.* Send it twice. In this script, `build_typical_request` and `send_and_read_usage` stand for the project's own helpers, and the second returns the usage values as a hash.

```ruby
METERS = %w[input_tokens cache_creation_input_tokens
            cache_read_input_tokens output_tokens]

body = build_typical_request
runs = [send_and_read_usage(body), send_and_read_usage(body)]

runs.each_with_index do |usage, i|
  METERS.each { |m| puts "request #{i + 1} #{m}: #{usage[m]}" }
end

exit 1 if runs[1]["cache_read_input_tokens"] == 0
```

*Task 3.* Explain the last line. The loop above it reports four meters per request, yet the exit statement tests just one value. A repeated, byte-identical request that reads zero tokens from the cache is what counts as failure, and the non-zero exit code reports it.

*Check your work.* The condition must index the second result, `runs[1]`, and must not involve the other three meters.